A curriculum developer reading the anthropics/k12-teacher-skills repository wants to know how the adult-facing parts of a lesson get written out, and what happens if that step fails.

The k12-lesson-plan-creation skill's guide claude-artifact.md has Claude make a Claude Doc for each document that became one, lesson plan first, titled with the lesson and the document's name. Everything from that document in `lesson.json`, the lesson's content file, goes into the Doc in the same order. A phase heading keeps its minutes, for example, and a `number_line` goes in as a picture, the way Claude Docs' own instructions say. Claude reads the first Doc back before writing the rest. If a Doc can't be created, Claude makes that document Design pages instead, the printable pages on the lesson's canvas, and doesn't mention Docs to the teacher.